Turning a natural language query into SQL on a complex database is one capability Anthropic's case study on Snowflake lists for Snowflake customers. Alongside it are conversational analytics at enterprise scale, with governance controls built in, and real-time insights drawn from structured and unstructured data alike. All three are offered through Snowflake's Cortex Analyst, into which Claude is integrated.